Every semester a new group of students joins Professor Haddad's clinic and the previous group leaves. He has never written down what students may copy into an AI session or what happens to files when they go, and he wants a checklist.

The `cold-start-interview` skill of Anthropic's `legal-clinic` plugin (repository anthropics/claude-for-legal) supplies one as an ethical precondition on privileged and confidential material. The clinic documents the data-handling rules it expects students to follow, covering:

- what gets pasted into sessions
- where outputs are stored
- who has access
- how long material is retained locally
- how student turnover affects access

The last item matches Haddad's situation directly, since a clinic's workforce turns over every semester. He confirms these rules with the school's IT or ethics office before students use the plugin on real client matters, and Claude captures his answers during setup.